A dive shop's email-sorting script had been written against OpenAI's chat completions interface. The owner's nephew, who maintained it on weekends, was curious how a Claude model would label the same inbox but had no appetite for a rewrite just to find out.

Anthropic launched an OpenAI-compatible API endpoint on February 27, 2025 for this kind of trial. It allowed developers to test Claude models in existing OpenAI integrations by changing only three things:

1. The API key
2. The base URL
3. The model name

The rest of the sorting script could stay as written. The scope of this compatibility layer was core chat completions functionality, which matched a script that sent an email's text and read back a label. The feature is documented under the name OpenAI SDK compatibility, and its stated purpose at launch was testing Claude models.